A one-rep drop on an eval task that never calls the new tool, with nothing in the trace to explain it, leads to a recommendation to run more reps rather than to fix or revert. Three conditions define this case: the loss is a single rep, the task does not use the subagent's tool, and no cause is visible in the trace. Step 4 of the skill in Anthropic's single-agent-loop-kit, which converts a subagent into a tool, calls such a result "unclear" and points to "When a result is unclear" in `SKILL.md` for the procedure.